Comparing a new Claude API request with an earlier one does not require keeping the earlier prompt's text. Hashes and token-count estimates are all the API holds for this job. It keeps them for a limited period, confines them to your organization and workspace, and applies them to nothing beyond the comparison. Such a record is called a fingerprint, and it is what cache diagnostics stores to locate the cause of a prompt cache miss.